Priya builds a research agent for a cycling magazine. It drives a browser, and she wants it to open only pages on the magazine's archive site. She uses the browser toolset (`browser_toolset_20260801`) in the Anthropic Python SDK, which gives the model member tools such as `navigate`. The SDK ships no URL policy, so she writes one: a function `url_policy(context, url)` that returns `None` to allow an address and raises `ToolError` to refuse it.

```py
from anthropic.tools import ToolError

def url_policy(context, url):
    if not url.startswith("https://example.com/"):
        raise ToolError(f"blocked: {url} is not on an allowed host")
```

She passes it as the `url_policy` option when constructing her driver, the class that controls the browser. The SDK runs it before each `navigate` reaches the driver. The `back`, `forward` and `reload` actions are not put to the policy. If the option is left unset, `navigate` is not checked at all.